**Showing users which articles an answer from Claude came from**

Customers who get an answer from an app often want to see the articles behind it, either to read further or to verify what they were told. To offer those links, the app needs to know the title and source, such as a web address, of every document Claude drew on. The Claude API provides this through citations: when the app sends retrieved documents as `search_result` blocks with citations enabled, Claude's answer includes the title and source of each one it used.